**What fields go into a basic Claude Managed Agents session in TypeScript, and what can I log once it's created?**

A basic call passes a reference to an existing agent, the ID of an environment, and the `async_tools` setting:

```typescript
const session = await client.beta.sessions.create({
  agent: { type: "agent", id: agent.id, version: agent.version },
  environment_id: environment.id,
  async_tools: { type: "enabled" },
});
console.log(session.id, session.status);
```

Here `client` is an `@anthropic-ai/sdk` client, `agent` is the result of `client.beta.agents.create`, and `environment` is the result of `client.beta.environments.create`. The returned session exposes `session.id` and `session.status`, both of which the last line prints. The method is in the SDK's beta namespace, so the path starts with `client.beta`.